**Where `"invite_deleted"` comes from**

A Claude API response containing the string `"invite_deleted"` describes an Invite that was deleted. The string is the fixed value of the `type` field, which holds the deleted object type, in the object returned by Delete Invite. That beta organization endpoint removes a pending invite through `DELETE /v1/organizations/invites/{invite_id}`, and its response uses no other `type` value for Invites.